Granting browser permission one website at a time became the way to answer Claude in Chrome permission cards in Cowork as of 2026-08-17. Claude Desktop v1.32352.0 left the switch in Settings unchanged, but it took the blanket choice off the cards themselves. The option that went away was labeled "Allow all browser actions".